**Reference: the tools of the TikTok for Business plugin for Claude**

The Claude marketplace listing for TikTok for Business names 24 tools, the operations that the plugin makes available for TikTok advertising. They appear alphabetically in the listing. Here they are sorted by the subject that their names indicate.

**Catalogs (six tools).** This is the largest family: `catalog_get`, `catalog_feed_get`, `catalog_overview_get`, `catalog_product_get`, `catalog_set_get` and `catalog_video_package_get`.

**Apps (three tools).** The names beginning with `app_` are `app_info_get`, `app_list_get` and `app_optimization_event_get`.

**Pixels, conversions and reports (three tools).** The plugin lists `pixel_list_get`, `custom_conversion_list_get` and the reporting tool `report_integrated_get`.

**Audiences (two tools).** Both carry the prefix `dmp_`: `dmp_custom_audience_list_get` and `dmp_saved_audience_list_get`.

**Creative material (three tools).** These are `creative_portfolio_list_get`, `file_image_ad_search` and `file_music_get`.

**Ad creation (one tool).** The tool for creating an ad is `smart_plus_ad_create`.

**Advertisers, identities and the rest (six tools).** The remaining names are `advertiser_info_get`, `auth_advertiser_get`, `bc_get`, `identity_get`, `identity_video_get` and `page_get`.

The groups add up to the full count: 6 + 3 + 3 + 2 + 3 + 1 + 6 = 24. A naming pattern runs through the list, since 22 of the tools end in `_get`. The two exceptions are `file_image_ad_search`, which ends in `_search`, and `smart_plus_ad_create`, which ends in `_create`.